**Q: Does the claude-tag-plugins code of conduct say what good behavior looks like, or is it only a list of things to avoid?**

It describes good behavior too. The Code of Conduct for the anthropics/claude-tag-plugins repository gives five examples of conduct that contributes to a positive environment:

- Demonstrating empathy and kindness toward other people.
- Being respectful of differing opinions, viewpoints and experiences.
- Giving constructive feedback and accepting it gracefully.
- Accepting responsibility, apologizing to those affected by one's mistakes, and learning from the experience.
- Focusing on what is best for the overall community, not just for individuals.

These appear under the heading "Our Standards", ahead of a separate list of unacceptable behavior.